During a screen-share, an engineering manager wants to hide the progress view next to the Claude Code transcript, then go through the rules marked for attention and record her approval of the plan. She is used to typing a long prefix before each command and asks what to enter.

The view is the early-access live progress pane of Anthropic's Code Modernization plugin, available when Claude Code starts with `CLAUDE_CODE_ENABLE_FUNCTION_HOOKS=1 claude`. The pane has three commands, and they are typed bare, without the `code-modernization:` prefix seen in commands such as `/code-modernization:modernize-status`:

```
/modernize-panel
/modernize-review-pane
/modernize-sign
```

`/modernize-panel` shows or hides the pane. `/modernize-review-pane` reviews the flagged rule cards inside it. `/modernize-sign` fills in the plan's approval block. Those three cover her requests in the order she made them.